**Q: What does "Make It Systematic" mean in the Bio-Research plugin?**

"Make It Systematic" is Intuition Pump #1, the first of the idea-generating prompts in the scientific-problem-selection skill of the Bio-Research plugin in Anthropic's knowledge-work-plugins repository. The prompt reads: "Take any one-off perturbation or measurement and make it systematic." Three examples come with it. Instead of mutating one enzyme, measure kinetic parameters across an entire enzyme family. In place of one CRISPR mutant, run a genome-wide screen with a transcriptomic readout. Where you would image one condition, do high-throughput imaging across thousands of conditions.